**Q: Our identity provider wants a scope and a resource indicator on token refreshes. Where do those go on a Claude API vault credential?**

Both go inside the `refresh` object of the `mcp_oauth` credential, which is the token refresh configuration you send to the beta endpoint `POST /v1/vaults/{vault_id}/credentials`. They don't go at the top level of `auth`. `resource` is the OAuth resource indicator, a string of up to 2047 characters. `scope` is the OAuth scope for the refresh request, up to 8192 characters. Each is optional, so you can send either, both or neither alongside the four required refresh fields. This is the `refresh` member of `auth`:

```json
"refresh": {
  "client_id": "YOUR_CLIENT_ID",
  "refresh_token": "YOUR_REFRESH_TOKEN",
  "token_endpoint": "https://auth.example.com/token",
  "token_endpoint_auth": { "type": "none" },
  "resource": "https://mcp.example.com",
  "scope": "read"
}
```